**Q: I've used subagents in Claude Code for a while. Architecturally, how is an agent team teammate different? Both get their own context window, don't they?**

They do, and the differences lie in communication and coordination. A subagent returns its result to the caller, and the main agent manages all of the work. One exception on communication: subagents that Claude named when spawning them can also message each other. A teammate in an agent team (experimental, disabled by default) is fully independent. Teammates message each other directly and coordinate among themselves through those messages. Agents that have the Task tools also coordinate through a shared task list.